**New to .NET and to Claude. Where should the "are you sure?" confirmation go for a file-deleting tool in the C# SDK's tool runner?**

Put it in the tool's `Run` method. Ask for confirmation at the top of `Run`, and if the user says no, return a "user declined" result instead of deleting the file.

The loop looks like a tempting place, because the C# tool runner (beta) has `runner.PushMessages(...)`, and some other SDKs let you deny a call by pushing your own results. In C#, that push does not stop the function, so the file would be deleted anyway. If you are free to leave the runner, a manual loop, where your code calls the Messages API and executes tools itself, is the recommended choice for human-in-the-loop approval.